# Decision guide: is the rule still in force?

Before redrafting a policy, the `/regulatory-legal:policy-redraft` skill in Anthropic's claude-for-legal repository tells Claude to test whether the regulation behind the gap is current. It borrows the rule-status check used by the `policy-diff` skill.

**Does any red flag apply?** There are three:

- The applicability or compliance date passed more than 30 days ago, and nothing confirms that it wasn't delayed.
- The rule is more than 12 months old.
- It is a politically contentious final rule. The skill notes that major rulemakings are frequently challenged.

**If a flag applies, look for changes.** Claude is to check a research MCP, web search if it is enabled, or the Federal Register docket. It searches for delays, stays, injunctions, rescission proposals, vacatur or amendments.

**If the rule can be verified as in force,** the redraft proceeds.

**If it cannot be verified,** this banner goes above the work-product header of the memo:

```
⚠️ RULE STATUS UNVERIFIED — I could not confirm this rule is currently in force. Final rules are frequently stayed, enjoined, delayed, or rescinded after publication. Do not apply this redraft until you confirm the rule's status at the Federal Register docket or with outside counsel.
```

Every effective or compliance date in the redraft is also tagged `[effective date per published rule — status unverified]`.

**Then the user chooses a next step.** The memo ends with five options. "Watch and wait" is meant for an uncertain rule status or an unavailable policy owner, and adds a revisit note to the gap tracker. The other four are to apply and get sign-off, to get more information on a specific change, to escalate to the owner or GC (general counsel) when the redraft raises something above the policy owner's authority, or to do something else.